Wen builds add-ons for the analysts at her research group. She wants one TypeScript release script that can register a new add-on with the group's Anthropic organization, look it up later and edit it.

Organization plugins in the Anthropic TypeScript SDK cover all three steps through `client.organization.plugins`. Each of these methods returns a `Plugin`:

```ts
await client.organization.plugins.create({ ...params });
await client.organization.plugins.retrieve(pluginID, { ...params });
await client.organization.plugins.update(pluginID, { ...params });
```

`create` sends POST /v1/organizations/plugins. `retrieve` sends GET /v1/organizations/plugins/{plugin_id}. `update` uses POST on /v1/organizations/plugins/{plugin_id}, so the HTTP method for editing is POST rather than PUT or PATCH. In the code, `client` is the SDK client, and `retrieve` and `update` both take the plugin ID first and a params object second.